**Q: When I register remote MCP servers on a session from the TypeScript Agent SDK, can I say up front how individual tools on that server should be permitted?**

Yes, for remote servers. Version 0.2.111 of the Claude Agent SDK for TypeScript extended the `mcp_set_servers` control request, the request that sets a session's MCP (Model Context Protocol) servers. Remote server entries, meaning http or sse ones, could from then on carry per-tool `permission_policy` values. Those values are applied to the session's allow/deny rules, so a policy is attached to each tool instead of to the server as a whole. Keep the condition in mind: the change was announced for remote (http/sse) entries in `mcp_set_servers`.